**Three tickets landed on me: locate where a sensitive system's access is attached, document Claude's setup in all Slack channels, and name the person who edited a setting. One tool for all of them?**

Two tools. The first two tickets call for a settings audit through the Claude Tag API (beta, Claude Enterprise organizations only). An audit fits when you need to know where access to a sensitive system is attached, when you must report how Claude is configured in every channel, and when you can't tell why Claude behaves as it does in one channel.

The third ticket is a different job. To find out who changed a setting, use Claude Tag Activity Feed events.